**Is an agent ID enough to create a session?**

*I created an agent on our self-hosted Claude Managed Agents server and have its ID. Can I start a session from Python with that alone?*

You need a second ID. A session takes both an agent ID, such as `agent_011CYm1BLqPXpQRk5khsSXrs`, and an environment ID, such as `env_01595EKxaaTTGwwY3kyXdtbs`. The agent's built-in tools, such as `bash`, run on a worker that serves that environment. Note the parameter names, `agent` and `environment_id`:

```python
import os

from anthropic import Anthropic

client = Anthropic()

session = client.beta.sessions.create(
    agent=os.environ["AGENT_ID"],
    environment_id=os.environ["ENVIRONMENT_ID"],
    initial_events=[
        {
            "type": "user.message",
            "content": [
                {"type": "text", "text": "List the files in the working directory."}
            ],
        },
    ],
)
print(session.id)
```

The printed session ID begins with `sesn_`. Run the script where `ANTHROPIC_BASE_URL` and `ANTHROPIC_API_KEY` point at your server.